**Q: I heard batching on Claude Sonnet 4.6 only makes the prompt side cheaper and that generated tokens stay full price. Our workload is output-heavy, so does it help us?**

It helps, because the discount applies in both directions. Batch API requests to Claude Sonnet 4.6 get 50% off input and 50% off output. The base rates are $3 per million tokens (MTok) for input and $15 per MTok for output, so batched work comes to $1.50 and $7.50.

Take a job with 4 million input tokens and 8 million output tokens. At base rates it costs $12 plus $120, or $132. Through the Batch API it costs $6 plus $60, or $66. Most of that saving comes from the output side.